"Where do I build a reviewer permission set and hand it to a team?" asks the engineering manager of a birdwatching app, who wants her infrastructure group to reach the organization's security review in claude.ai.

Both steps happen on the Roles settings page, at https://claude.ai/admin-settings/roles under **Organization settings**. Custom roles are set up there and assigned to groups there.

Open the custom role's **Admin permissions** tab and look for a **Security posture** row. If it exists, its **Can view** setting lets members see the Security posture page, and **Can manage** also lets them attest and clear attestations. **Owner access** is a separate row on the same tab, and it additionally allows turning the page off and on.

The role works only for members whose role type on the Members page is **Custom**. Organizations on a HIPAA-ready Enterprise plan do not have the **Security posture** row.